**Troubleshooting: A Claude Support Chatbot Replies Too Slowly**

**Symptom.** Customers wait too long for answers from a support agent running on Claude Opus 5.6 through the Claude API.

**Background.** Claude Opus 5.6 is the suggested first choice for support because it balances cost, accuracy and response time, and it suits complex, multistep conversations that need deep reasoning. Model choice trades among those three, so some deployments will want more speed.

**Fix 1: lower the effort level.** Reducing the effort setting is the first step toward faster replies, and it needs no change of model.

**Fix 2: try Claude Haiku 5.5.** Move to this step if replies remain slow because of tool use, long prompts, or retrieval-augmented generation (RAG), the practice of supplying retrieved information in context. For top speed on Claude Haiku 5.5, use `low` effort. Chat and short tool tasks are a good match for that level.

**Verify that quality held.** After either fix, rerun your evaluations against these benchmarks:

- Query comprehension accuracy should be at least 95 percent. Review sample conversations to confirm that Claude correctly reads intent, critical next steps and what resolution looks like.
- Response relevance should be at least 90 percent. Use LLM-based grading to rate many responses against the customer's actual question.
- Sentiment should be maintained or improved in 90 percent of interactions, measured with sentiment analysis tools when each conversation opens and when it closes.
- The customer satisfaction (CSAT) score, normally gathered by survey after the chat, should be 4 out of 5 or better.